The repository at https://github.com/anthropics/skills supplies the workaround for a gap in self-hosted Claude Managed Agents. An agent ported from the hosted service that names the prebuilt `pdf` skill is refused by a self-hosted server, and the same happens with `docx`, `pptx`, and `xlsx`. Uploading the source of the skill you need from that repository makes it available on your server as a custom skill.